The setup wizard of a patent-search product has one checkbox labeled "Mythos models," shown to every customer regardless of cloud. The product's deep-search mode has Claude run many search calls from a script and filter the hits before reading them.

That mode relies on programmatic tool calling, where Claude's code calls tools inside a code execution container (Messages API, tool version `code_execution_20260120` or later). A single checkbox can't describe Claude Mythos support, because it varies by platform:

| Platform | Mythos models listed |
| --- | --- |
| Claude API | Four: 5.2, 5.1, 5, Preview |
| Claude Models on Google Cloud (Anthropic managed) | Three: 5.2, 5.1, 5 |
| Microsoft Foundry (hosted on Anthropic) | Three: 5.2, 5.1, 5 |
| Claude Platform on AWS | None |

The wizard should ask for the platform first, then show that row's models and hide the option for Claude Platform on AWS.